While cleaning up a workflow file, an intern named Arjun finds a last step that only runs `true`. It looks useless, and he is about to delete it.

The step belongs to the sample workflow of the Claude Security plugin for Claude Code and must be kept as it is:

```yaml
- name: Receipt ${{ steps.claude-security.outputs.receipt }}
  if: always()
  run: "true"
```

Without this `Receipt` step, "Re-run all jobs" posts the comments again.

Each scan of a pull request by the Claude Security GitHub Action posts one comment review. It never posts an approval or a request for changes. The line under the review's heading says whether the check passes, and why, so that is where Arjun's teammates read the outcome. Each scan also uploads a small artifact as its receipt.